Before the first test of a theater's seating-chart agent, the developer provisions a fresh host, creates a service account for the notification handler, and expects the agent's working folder to appear by itself.

A webhook-triggered self-hosted worker in Claude Managed Agents (beta) needs that directory in advance. Anthropic's samples use `/workspace`, passed in Python as `client.beta.environments.work.worker(workdir="/workspace")`. It must be created on the handler host before the handler starts, and the user that runs the handler must be able to write to it. Here that user is the new service account.

Trying the setup on a Mac needs an adjustment. macOS has a read-only root volume, so `mkdir` cannot create `/workspace`. Create `~/workspace` instead, and give `workdir` the full path printed by `echo ~/workspace`, because the SDK doesn't expand `~`.